When an API error terminates a conversation in the TypeScript Agent SDK, the HTTP status code of that error is reported on the final result message, `SDKResultMessage`. It is declared on the success arm, the shape with `subtype: "success"`, and not on the error arm. A turn that finished with no API error leaves the value as `null` or omits it entirely. The field to read is `api_error_status`.

```typescript
api_error_status?: number | null;
```